To send Claude Code traffic through one LLM gateway (your organization's proxy in front of the model provider) no matter which project you open, put the base URL and credential in the settings file that spans all your projects instead of one scoped to a single project. That file is `~/.claude/settings.json`, and Windows users find it at `%USERPROFILE%\.claude\settings.json`. Write the gateway variables inside its `env` block.